**Deciding whether an agent is finished or has tools to run**

After each Claude API response, an agent has to decide between returning its answer and handling tool calls. The Python agent for Programmatic Tool Calling (PTC) in the Claude Cookbook (November 24, 2025, beta messages API) returns the first `BetaTextBlock` text when the turn has ended. When tools are requested, it records the assistant's response in the conversation first and only then processes the calls:

```python
if response.stop_reason == "tool_use":
    messages.append({"role": "assistant", "content": response.content})
```

The two cases are the values `"end_turn"` and `"tool_use"` of `response.stop_reason`. Token use is counted by summing `response.usage.input_tokens + response.usage.output_tokens` across responses.